**Placing a rule in a shopping or merchant agent**

Deciding where an instruction belongs starts with asking when it applies. Guidance that matters only as one call's arguments are written goes in that tool's description (`build_tools`, `tools/registry.py`). Guidance for most turns, covering cart and checkout, the staged-write contract, presentation grammar, tool order and trust rules, goes in the static prompt (`build_static_system`, `prompt.py`). Multi-step procedures for a minority of requests become skills loaded on demand, and any rule the core journey needs on most conversations moves a layer down. This layering comes from the commerce-architecture skill in the commerce-builder plugin of anthropics/commerce-agents.